**`OfficeWebAddinDeveloperExtras`**

`OfficeWebAddinDeveloperExtras` is the macOS setting behind gate 1, the first of three requirements that the debug command of Anthropic's `claude-for-msft-365-install` plugin lists for inspecting the Claude Office add-in with Safari Web Inspector. It is written separately for Excel, PowerPoint and Word, and the Office app must be quit before the write:

```bash
defaults write com.microsoft.Excel OfficeWebAddinDeveloperExtras -bool true
defaults write com.microsoft.Powerpoint OfficeWebAddinDeveloperExtras -bool true
defaults write com.microsoft.Word OfficeWebAddinDeveloperExtras -bool true
```

With the value set to true, right-clicking inside the add-in's task pane offers **Inspect Element**.